**Q: The settings getters on `IZoomVideoSDK` in the Zoom Video SDK for Linux all start with lowercase `get`, so the audio device test one should be `getAudioDeviceTestHelper()`, right?**

A: No, that one is the exception. It is `GetAudioDeviceTestHelper()`, with a capital G, and it returns an `IZoomVideoSDKTestAudioDeviceHelper*`, the helper for audio device testing. The other four settings getters use a lowercase `get`:

```cpp
virtual IZoomVideoSDKAudioSettingHelper* getAudioSettingHelper() = 0;
virtual IZoomVideoSDKVideoSettingHelper* getVideoSettingHelper() = 0;
virtual IZoomVideoSDKShareSettingHelper* getShareSettingHelper() = 0;
virtual IZoomVideoSDKTestAudioDeviceHelper* GetAudioDeviceTestHelper() = 0;
virtual IZoomVideoSDKNetworkConnectionHelper* getNetworkConnectionHelper() = 0;
```

The word order also differs between the method name ("AudioDeviceTest") and its return type ("TestAudioDevice").